The `str_replace` command of the Claude API's text editor tool (`str_replace_based_edit_tool`) looks for an exact piece of text in a file and replaces it. When nothing in the file matches, the application executing the command should answer Claude with a `tool_result` block that is marked as an error and explains that the search came up empty:

```json
{
  "type": "tool_result",
  "tool_use_id": "toolu_01A09q90qw90lq917835lq9",
  "content": "Error: No match found for replacement. Please check your text and try again.",
  "is_error": true
}
```